**Doesn't the user data scope cover write access too? My cleanup tool for code artifacts fails on every `DELETE` in the Claude Compliance API.**

No. `read:compliance_user_data` only reads. A Compliance Access Key without the delete scope gets a 403 `permission_error` on any `DELETE` for chats, files, projects, or code artifacts:

```text
Missing required scopes. Got: ['read:compliance_user_data'] Needed: ['delete:compliance_user_data']
```

`Got:` lists what the key carries, and `Needed:` names what the delete endpoint requires. A key's scopes can't change after creation, so create a new Compliance Access Key with `delete:compliance_user_data` selected. The two scopes are separate on purpose, so that read-only audit keys cannot remove content.